**`created_by` as the check before an automated plugin delete**

`created_by` tells a script whether its pipeline created a plugin in the Claude Enterprise Plugins API, whose inventory also includes plugins that members and administrators add in claude.ai. Before deleting a plugin as the pipeline's own, confirm that the value is an `api_actor` with the `api_key_id` of one of the pipeline's keys:

```json
"created_by": { "type": "api_actor", "api_key_id": "apikey_01Nq9vN6rT2zH7uW4bX5mR8s" }
```

Repeat the check on every version, reading all pages of `GET /v1/organizations/plugins/{plugin_id}/versions`, because a delete also removes versions that others added. Any other value, including `null`, rules out automatic deletion.